**Decision guide: fix, pause, or dismiss a flagged agent**

When risk detection in Claude Managed Agents flags an agent, the administrator's choice depends on what the evidence shows and whether the agent has to stop right away.

**Start with the evidence.** A finding is risk detection's report on a flagged act. Expanding one shows a description of the act under **What Claude found**, supporting excerpts under **From the transcript**, and a recommendation under **What to do**. If the excerpts leave you unsure, open one and use **Open session** to read everything that happened in that session.

**The flag is correct.** Apply the fix that **What to do** recommends.

**The flag is correct and the agent must stop first.** Pause it. On the page that lists the agent's findings, click **Pause agent** and confirm. Apply the fix and update existing sessions, then click **Resume** and confirm with **Resume agent**. Weigh the cost beforehand: a pause halts every running session of that agent, prevents new ones from starting, and ends the sandboxes of all its sessions. Those sandboxes do not return on resume.

**The flag is wrong.** Dismiss it. Open the menu (⋯) on the row for that session and click **Dismiss session**. Because a dismissal is irreversible, finish reading the evidence before you click.